To give Claude Code's auto mode classifier extra information about what a tool call returned, attach an annotation to the call's result from a PostToolUse hook. The classifier, which reviews actions in place of a permission prompt, treats that annotation as context supplied by the application. On Claude Code v2.1.236 or later, the hook field that carries it is `classifierContext`.